Rate increases arrive inside recurring bills, and an auto-approved payment run is where they slip past. A bill that matches last month's vendor and account is safe to code automatically, but the match does not show that the amount is correct. For this reason Claude is told to put such a bill in the payment proposal with any change in amount flagged, because the owner often has not agreed to it. The guidance is part of the ap-processor skill in Anthropic's Small Business plugin.